Text for Claude can be written in two forms in a Messages API request: a plain string or an array of blocks. Either form goes in a message's `content` field. The Python example below uses an array with one `text` block. It places the message in `messages`, adds `model` and `max_tokens`, and passes all three to `anthropic.Anthropic().messages.create`.

```python
import anthropic

message = anthropic.Anthropic().messages.create(
    model="claude-opus-5-6",
    max_tokens=1024,
    messages=[
        {
            "role": "user",
            "content": [{"type": "text", "text": "Hello, Claude"}],
        }
    ],
)
print(message)
```